Kenji maintains an internal dashboard for a game studio. After a teammate retires an agent's container of notes, he wants the dashboard to show its name and the archive time, and he needs to know what the call hands back.

In the Claude API (beta), `POST /v1/memory_stores/{memory_store_id}/archive` archives a memory store, a named container for agent memories, and returns a `BetaManagedAgentsMemoryStore` object. An example 200 response, with placeholder values:

```json
{
  "id": "id",
  "archived_at": "2019-12-27T18:11:19.117Z",
  "created_at": "2019-12-27T18:11:19.117Z",
  "description": "description",
  "metadata": {
    "foo": "string"
  },
  "name": "name",
  "type": "memory_store",
  "updated_at": "2019-12-27T18:11:19.117Z"
}
```

Kenji can take `name` and `archived_at` straight from this body. It also shows `id`, `created_at`, `updated_at`, `description`, string-valued `metadata` and a `type` of `"memory_store"`. He shouldn't test against a store in use, as an archive can't be reversed.